**How to display a remote screen share with the Zoom Video SDK for Windows**

These steps follow the Windows Video SDK skill in the Zoom plugin for Claude (anthropics/knowledge-work-plugins). The skill marks one point as critical: share subscription does not work like video subscription. Calling `user->GetShareCanvas()->subscribeWithView(hwnd, ...)` will not work for remote screen shares. The canvas has to come from the `IZoomVideoSDKShareAction` object that the SDK passes to the `onUserShareStatusChanged` callback.

1. Implement `onUserShareStatusChanged`, which receives a share helper, the user and the share action.
2. Return at once when `pShareAction` is null.
3. Read the status with `pShareAction->getShareStatus()`.
4. For `ZoomVideoSDKShareStatus_Start` or `ZoomVideoSDKShareStatus_Resume`, fetch the canvas with `pShareAction->getShareCanvas()` and subscribe it to your share window, using the aspect `ZoomVideoSDKVideoAspect_Original`.
5. For `ZoomVideoSDKShareStatus_Stop`, fetch the canvas the same way and unsubscribe it from that window.

In the code below, `shareWindow_` is the window that shows the share:

```cpp
void onUserShareStatusChanged(IZoomVideoSDKShareHelper* pShareHelper,
                               IZoomVideoSDKUser* pUser,
                               IZoomVideoSDKShareAction* pShareAction) {
    if (!pShareAction) return;

    ZoomVideoSDKShareStatus status = pShareAction->getShareStatus();

    if (status == ZoomVideoSDKShareStatus_Start ||
        status == ZoomVideoSDKShareStatus_Resume) {
        IZoomVideoSDKCanvas* shareCanvas = pShareAction->getShareCanvas();
        if (shareCanvas) {
            shareCanvas->subscribeWithView(shareWindow_,
                ZoomVideoSDKVideoAspect_Original);
        }
    }
    else if (status == ZoomVideoSDKShareStatus_Stop) {
        IZoomVideoSDKCanvas* shareCanvas = pShareAction->getShareCanvas();
        if (shareCanvas) {
            shareCanvas->unSubscribeWithView(shareWindow_);
        }
    }
}
```

Both branches check that `shareCanvas` is non-null before using it. The `pUser` argument is not where the canvas comes from in either branch.